An analyst who writes Python wants to add a market-size table, two captions and a company logo to a slide, and wonders whether to write the slide markup by hand or use a library. The PowerPoint XML Reference in the pitch-deck skill of the anthropics/financial-services repository answers in favor of the library python-pptx.

It says to use python-pptx for creating new tables, adding text boxes, inserting images, most shape creation, and any operation where python-pptx provides an API. The reason it gives for tables is that python-pptx handles cell structure and relationships automatically. Relationships matter because the reference warns that missing ones can corrupt a whole PowerPoint file.

All three of the analyst's jobs fall on that list: the table is a new table, the captions are text boxes, and the logo is an image. None of them calls for hand-written XML.